**`<robot_credentials>`: format for a computer use login**

`<robot_credentials>` illustrates how to pass a username and password when the Claude API computer use tool has to log in: both go in the prompt, wrapped in XML tags.

```
<robot_credentials>
username: example_user
password: example_password
</robot_credentials>
```

Running computer use in applications that require login increases the risk of bad outcomes caused by prompt injection. Go through the "Mitigate jailbreaks and prompt injections" guidance before you provide credentials to the model.